Before narrowing `/v1/organizations/usage_report/messages` to a given workspace or key, an admin has to fetch the right identifier from somewhere else. A workspace ID such as `wrkspc_01JwQvzr7rXLA5AGx3HKfFUJ` has two possible origins: the Claude Console, or the List Workspaces endpoint. For an API key ID, which looks like `apikey_01ABC123DEF456GHI789JKL`, the lookup is the List API Keys endpoint. The report being filtered is the usage endpoint of the legacy Usage and Cost API, supported for Claude Console organizations on Claude Platform.